Crossword setters at a puzzle publisher submit grids as text files, and an editor wants an agent to search them for repeated clues, run a grid-checking script, look up doubtful facts online and fix typos. The company's lone developer has no server to spare for running any of that.

A cloud sandbox in Claude Managed Agents supplies the place. It is an isolated Linux container on Anthropic-managed infrastructure, where a session's tools and code run. Inside its sandbox the agent works with the agent toolset, a set of eight built-in tools: bash, read, write, edit, glob, grep, web fetch and web search.

Those tools line up with the editor's list. The agent can use glob and grep to hunt for repeated clues, bash to run the script, web search and web fetch to check facts, and edit to correct the files.